**A model missing from the list in Claude Desktop**

When a Claude for Government member cannot find a model in Claude Desktop, one possible cause is that the model requires a later app version than the member is running. In that case, updating Claude Desktop is the step needed before the model can show up. Hiding models that an older app version cannot support was a change to the Claude Desktop model picker made in release 2026.09.22.1.